**I'm an enterprise architect, and we already have middleware, data platforms and an agent orchestration layer. Does any MCP group consider how the protocol slots into all that?**

The Model Context Protocol (MCP) Enterprise Interest Group does. One of its in-scope domains, MCP in enterprise architecture, is about defining how MCP fits into the broader architecture of an enterprise, and it includes the three things you list: integration with existing middleware, data platforms and agent orchestration layers. Like the group's other domains, it is explored with one goal, finding enterprise deployment requirements that MCP does not address at the protocol level today. Expect vendor-neutral discussion of protocol-level patterns, since product-specific solutions are out of scope.